An accounting firm built an invoice-sorting assistant for its staff and now plans to open it to clients. The company accepted the terms for Enterprise Frontier Safeguards (EFS), in beta on Claude Platform, and the developer expects to relabel the organization in the Verification Portal on launch day.

Opening to clients means going from **Internal use** (only the team uses Claude) to **Customer use** (people outside the business use the product). Anthropic support handles some of these switches. Examples are organizations whose company accepted the terms, organizations with Cyber Verification Program access, and organizations with any form of zero data retention. The firm matches the first example, so the developer contacts support. The switch ends access that's only for internal use, can block some requests, and can't be reversed by the firm itself.